"New agents join weekly and require proper training and familiarity with procedures," said Coinbase Senior Engineering Manager Varsha Mahadevan in Anthropic's case study on the exchange's use of Claude. Mahadevan's account is that the Agent Assist chatbot streamlines this onboarding, since newcomers can use it to query knowledge bases, and it provides multi-lingual support and efficient processing of a wide range of unstructured text inputs.